`parent_thread_id` and `agent` together identify an advisor thread in the thread list of a Claude Managed Agents (beta) session. For a thread that ran a consultation with the advisor (the model that the primary thread consults mid-turn), `parent_thread_id` is set to the primary thread. The `agent` value has the type `advisor` and the model that was configured. With `claude-opus-5-6` as the advisor, it is:

```json
{"type": "advisor", "model": "claude-opus-5-6"}
```